Suppose an admin at a penetration testing firm wants to give a colleague from a different department the same offensive-security access to Claude that the approved red team has. That isn't allowed, because only people on the team that the application named can be added after approval. Eligible teammates still have to satisfy the security requirements for the tier and can't push the headcount past its limit. This named-team restriction belongs to the Red Team Access and Specialized Access tiers of Anthropic's Cyber Verification Program (CVP).